A new team member who learns best interactively does not have to start with Anthropic's written guide to prompting Claude, because interactive tutorials are available as a first step instead. The example-filled option teaches fundamentals, though it targets Claude 3 models, and "Prompting best practices" takes precedence where their advice diverges. That tutorial is on GitHub at https://github.com/anthropics/prompt-eng-interactive-tutorial.